**Harness repo versus separate target repo in the long-horizon coding agent demo**

The original harness repo of the long-horizon coding agent demo (anthropics/riv2025-long-horizon-coding-agent-demo, now archived) has `prompts/` committed, so cloning it gives the `claude_code.py` subprocess everything it needs. A separate target repo is the intended deployment pattern, and it is typically a thin repo containing only `.github/` workflows. In that setup the prompts are baked into the Docker image at `/app/prompts/`, but the subprocess's working directory points at the cloned repo, which has no prompts.